**My stream missed the first half of the session. Is that history gone?**

*I opened the event stream late on a Claude Managed Agents session, and nothing from before that moment showed up. I assumed the stream would replay it.*

It won't replay. A stream delivers only the events emitted after it opens. The earlier events are still available through a separate list call, which retrieves the session's full event history. With the Python SDK (Managed Agents is in beta, so the call sits under `client.beta`):

```python
events = client.beta.sessions.events.list(session.id)
for event in events.data:
    print(f"[{event.type}] {event.processed_at}")
```

The events come back in `events.data`. Each one carries fields such as `type`, the event type string (for example `agent.message`), and `processed_at`, both of which the loop prints.